**Q: With Managed Agents outcomes, I assume a `failed` result means the agent missed the criteria and will try again?**

That describes `needs_revision`. In the Claude API's Managed Agents beta, it is the only `result` on `span.outcome_evaluation_end` that is followed by another evaluation cycle, and it means the criteria were not met. The other four results are terminal:

- `satisfied`: the criteria were met, and the session goes idle.
- `max_iterations_reached`: the evaluation budget is exhausted with criteria still unmet. One final acknowledgment turn follows before the session goes idle, but no further evaluation runs.
- `failed`: the grader determined that the rubric does not apply to the deliverables.
- `interrupted`: the user sent an interrupt while evaluation was in progress.

After `failed`, no further evaluation cycle follows. The event's `explanation` field describes the verdict.